**What is the Fulfil listing in the Claude marketplace?**

It is a connector that links Claude to Fulfil, an ERP (enterprise resource planning system) for growing e-commerce brands. The connector is listed in the Claude marketplace on claude.com, and its purpose is to let users ask questions about their business and get work done inside Fulfil through Claude. The listing names five areas it covers: orders, inventory, fulfillment, EDI (electronic data interchange) and accounting. Its summary line reads: "Ask questions and get work done in Fulfil, the ERP for growing e-commerce brands: orders, inventory, fulfillment, EDI and accounting." The listing has an Add to Claude link.